**How `ANTHROPIC_API_KEY` interacts with a CLI sign-in**

`ANTHROPIC_API_KEY` is the environment variable whose presence stops a CLI sign-in from being picked up automatically. Normally, once you have signed in with the `ant` CLI, both the Claude SDK and the CLI itself use those credentials on their own:

```bash
ant auth login
```

That automatic use holds unless `ANTHROPIC_API_KEY` is set. To have the signed-in credentials apply, run your code in an environment where the variable is not set.